Newest first is the order in which a Claude Enterprise organization's plugins come back when they are listed, because the sort key is `created_at`, descending. That listing is not limited to what the organization itself publishes: plugins that members keep in their own personal marketplaces appear alongside those in the organization's marketplaces. The request that produces it is `GET /v1/organizations/plugins` in the Plugins API, and the Enterprise Admin API key behind it needs `read:plugins`.